A spreadsheet of file IDs, maintained by hand, is how a sports-equipment rental shop keeps track of the manuals it has uploaded for Claude. Nobody trusts it anymore. The shop's Rust developer wants a small admin command that shows what is really there, looks up a single manual and removes outdated ones.

The Files API covers these jobs, and the Anthropic Rust SDK exposes them on `client.files()`, the same entry point that offers `upload` and `download`. Three further methods manage files:

- `list` lists the files, which replaces the spreadsheet.
- `retrieve_metadata` gets a file's metadata, which suits the lookup command.
- `delete` removes a file, which takes care of retired manuals.

None of these methods needs a beta header, so the admin command can use the client that the shop's service already has.